An HR administrator asks the company's policy assistant about parental leave and gets an answer that omits the notice period, which sits in a different part of the handbook. The developer who maintains the tool suspects that the paragraph was never fetched.

Recall, as defined in the Claude Cookbook's guide on retrieval augmented generation (RAG), measures exactly this completeness. It is the share of all correct chunks, meaning relevant passages, that the search actually retrieved: |Retrieved ∩ Correct| / |Correct|. Low recall shows that important chunks are being missed. The metric is crucial for making sure the LLM has all the information it needs. When a question depends on two handbook passages and only one comes back, recall is 0.5.

In the guide's Python code, `retrieved_links` holds the links of the returned chunks:

```python
correct_links = set(item["correct_chunks"])
true_positives = len(set(retrieved_links) & correct_links)
recall = true_positives / len(correct_links) if correct_links else 0
```